**`load_scenario_invalid` in the MCP Inspector**

`load_scenario_invalid` is the error for every problem with a `--load-scenario` file. The MCP Inspector exits `1` with it before anything connects. Unknown keys in a step count as problems, so a typo fails the run where it would otherwise have silently sent no arguments. This step is rejected because it says `"argument"` in place of `args`:

```json
{ "method": "tools/call", "tool": "search", "argument": { "query": "mcp" } }
```